**The `safeguards` field and `dangerous-tool-use-2026-09-03`**

`safeguards` is the request body field that Claude Code sends for server-side classifier review in auto mode. It pairs with the `anthropic-beta` value that asks for the review, currently `dangerous-tool-use-2026-09-03`, and the outcome arrives in the response's `safeguard_results` field. An LLM gateway must forward the header and the field unchanged. A gateway that allows beta values by name has to allow this value and still pass the field. Responses and streaming events must also come back untouched, including `safeguard_results` and tool-use IDs.